**The badge says Idle, but the job isn't finished**

A developer testing a log-cleanup agent for a video-hosting site glances at the session in her browser and sees the badge **Idle**. She assumes the work is done, checks the files, and finds that nothing has changed.

In the console of a self-hosted Claude Managed Agents server, the browser interface served at the API's address, **Idle** is also what the badge says while a tool call is waiting for you. The agent may be paused on her decision.

To find out, she looks through the session's page for the tool call's card. A call that is waiting for a person shows two buttons on its card, **Approve** and **Deny**. She reads what the call intends to do and clicks one of them.